**Why the old prompt templates look so strange**

An engineer inherits a crossword-clue generator that was built on an unrefined language model. Its prompts never ask for anything. They imitate half-finished puzzle pages and leave a gap for the model to continue.

Pretraining explains the style. It is the initial process of training a language model on a large unlabeled corpus of text. Autoregressive models, such as Claude's underlying model, are pretrained to predict the next word given the preceding text in a document. A model at that stage is not inherently good at answering questions or following instructions, and eliciting a wanted behavior often takes deep prompt engineering skill.

Fine-tuning and RLHF (reinforcement learning from human feedback) refine pretrained models. Claude has been through both, so the engineer porting to the Claude API is working with an assistant, not a bare model.